Writing the design notes for a wine importer's tasting-notes agent, a developer reaches the line "what happens to prompts after they reach the model?" The agent server runs on the importer's machines and uses the default inference provider, the service that answers model calls, which is the Claude API.

For self-hosted Claude Managed Agents on the Claude API, the answer is the data retention agreement and settings that the organization has with Anthropic. Anthropic's standard retention is described in its [commercial data retention policy](https://privacy.claude.com/en/articles/7996866-how-long-do-you-store-my-organization-s-data). If the organization has a legacy zero data retention (Legacy ZDR) arrangement, it covers these calls in the same way as other Messages API calls.

One check remains before the line is finished. Some models have their own data retention requirement, which applies wherever they're offered, so the developer looks up the chosen model under model-specific data retention requirements in Anthropic's data retention guide.